**Am I remembering right that Tasklet had just five engineers?**

That's correct as of Anthropic's case study on the company. Tasklet's five-engineer team used Claude Code for all internal development. It shipped production code 4+ times per day, and since launch it had put out major architectural releases roughly every three weeks. CEO Andrew Lee commented, "It's amazing what we can do with five engineers and Claude Code." This internal use was in addition to the Claude models that power Tasklet's customer-facing automation agents.